**I'm new to Claude Tag. What does the Python call look like for adding a credential that uses my `private-key.pem` file?**

Use the credentials `create` method in the Python SDK with an `oauth2_jwt_bearer` credential, the type that has Claude Tag sign a JWT with your RSA key and exchange it for an access token. The Claude Tag API is in beta, is limited to Claude Enterprise organizations, and takes an Enterprise Admin API key.

```python
from pathlib import Path

import anthropic

client = anthropic.Anthropic()

credential = client.beta.organization.claude_tag.bundles.credentials.create(
    "capp_011CZkZjLP1cWxj5EtMmdgbq",
    display_name="Customer records",
    allowed_hosts=["crm.example.com"],
    auth={
        "type": "oauth2_jwt_bearer",
        "private_key": Path("private-key.pem").read_text(),
        "token_endpoint": "https://login.example.com/oauth2/token",
        "issuer": "crm-client",
        "audience": "https://login.example.com",
    },
)

print(credential.id)
```

The first positional argument is the ID of the Bundle that will hold the credential. The key goes in as the file's text, and `credential.id` gives the new credential's ID.